**Token endpoint format for a Claude Tag authorization server**

*Our OAuth token URL is `https://auth.example.com:8443/token?tenant=7`. OK for the Token endpoint field?*

No, on two counts: it has a port and a query. When you connect an authorization server for Claude Tag federated agent access, the **Token endpoint** must be a full HTTPS URL of at most 256 characters (current behavior, may change). A path is allowed but optional. The URL can't include a port, query, fragment, user name, password, spaces, or special characters. The host follows the same rules as a gateway address, and a trailing slash is dropped. An address shaped like `https://auth.example.com/oauth2/token` fits the format.